**Q: I saw a URN ending in `wag` and figured it belongs in `grant_types_supported`. Right? This is for Claude Managed Agents.**

Wrong field. Two URNs are involved when your OAuth authorization server accepts workload authorization grants (beta, available by request), the JWTs that Anthropic sends to identify an agent, and each has its own place in the authorization server metadata:

| Field | Value to add | Optional? |
| --- | --- | --- |
| `grant_types_supported` | `urn:ietf:params:oauth:grant-type:jwt-bearer` | No |
| `authorization_grant_profiles_supported` | `urn:ietf:params:oauth:grant-profile:wag` | Yes |

The `wag` profile value advertises that your server supports workload authorization grants, and you can leave it out. The `jwt-bearer` grant type is the one to add in every case.